"Search is not real-time" is one of the common pitfalls named in the slack-search skill, part of the partner-built Slack plugin in the GitHub repository anthropics/knowledge-work-plugins. The skill explains that very recent messages, meaning those from the last few seconds, may not appear in Slack search results. Its remedy is to use the `slack_read_channel` tool whenever the most recent messages are needed.